How soon can the previous key be revoked at an outside service once Claude Tag has been given a new one? Not immediately: allow a few minutes first. The changeover happens within about a minute, and it extends to work that Claude already has in progress. This timing describes secret rotation for a credential in a Claude Tag Bundle, which holds what Claude needs to use services from Slack, when the rotation is done with an update in the Claude Tag API, a beta limited to Claude Enterprise organizations.